**An old card can still be charged after a card change in Claude**

Devon left a consulting firm and switched his web-purchased Claude Max subscription from the firm's card to his personal one. He assumes that the firm's card disappeared with the change.

It did not. On Claude Pro, Max, and Ultra subscriptions purchased on the web, the new card becomes the default payment method, while the previous card stays saved and usually still appears in the list of payment methods in Settings > Billing until it is removed. Depending on the account, a saved card may be charged if the default card is declined.

Devon should therefore remove any card that he does not want used. In Settings > Billing he opens the three-dot menu (More actions) next to the firm's card and chooses "Remove".